**Q: I'm new to managing Claude Desktop and inherited a profile with `coworkTabEnabled` and `chatTabEnabled` in it. I can't find either one in the policy templates. Are they typos?**

They are real keys, but deprecated ones. Claude Desktop v4.16336.0 (2026-11-03) deprecated `coworkTabEnabled`, `chatTabEnabled` and `chatAdvancedFileAnalysisEnabled` and took them out of the policy templates. Their replacement is the `desktopHome` key.

That release set two dates. From November 17, 2026, users see a warning in the app for as long as any of the three is still set. From 12:00 PM PT on December 17, 2026, v4.16336.0 and later versions ignore them. Releases older than v4.16336.0 continue to read the keys, so devices on different versions can treat one profile differently.